**Credit tokens and `speed` in a self-written retry**

A credit token stays valid on a refusal retry only under rules about which request fields must match. For `speed`, the fast mode setting on the Claude API, the rule is one-directional: deleting it keeps the token valid, and adding it does not. In retry code that you write, delete `speed` to run at standard speed. Retain it only where you have fast mode on the fallback model, together with any beta that fast mode needs.